Arjun's scheduled agent replies in paragraphs, and a brittle regular expression fishes the outcome out for his ticketing script. Whenever the wording shifts, the script breaks.

The Claude Agent SDK has an option for this: `output_format` takes a JSON schema, and the reply arrives on `ResultMessage.structured_output` already shaped to it. In Python, Arjun writes the schema as a dictionary:

```python
SCHEMA = {
    "type": "object",
    "properties": {
        "review_id": {"type": "string"},
        "verdict": {"type": "string", "enum": ["ok", "concerns"]},
    },
    "required": ["review_id", "verdict"],
}
```

He supplies that schema through `output_format`, then reads `verdict` and `review_id` by field from `structured_output`. The approach suits scheduled agents whose consumers are programs, and the Claude Cookbook scheduled repository reviewer returns its reviews the same way.